`POST /oauth/devicecode` is the first request in Zoom's Device Authorization Flow, as the Zoom plugin's OAuth flows guide describes it. The device, such as a TV or kiosk, sends its `client_id`, and the Zoom OAuth server answers with `device_code`, `user_code`, `verification_uri` and `interval`. The guide's implementation makes the call with `axios` and the `query-string` package, imported as `qs`.

```javascript
const response = await axios.post(
  'https://zoom.us/oauth/devicecode',
  qs.stringify({
    client_id: process.env.ZOOM_CLIENT_ID
  }),
  {
    headers: {
      'Content-Type': 'application/x-www-form-urlencoded'
    }
  }
);
```